Always available, the Claude tool access mode that loads all connectors (connected services) at the start of a conversation, is recommended in two situations. The first is having fewer than 10 connectors, all used frequently. The second is needing a specific connector to work every time without fail. Choosing it means spending more conversation space upfront. It is open to all users on Claude, Cowork, Claude Desktop, and Claude Mobile (iOS and Android).